# How to start a Python project for the Claude API on Windows with WSL

These steps prepare a Windows machine to call the Claude API from the Anthropic Python SDK, authenticating through `ant`, the Claude command-line tool. Run every command inside Windows Subsystem for Linux (WSL).

1. Sign up for a Claude Console account at https://platform.claude.com/, or sign in to an existing one. A first call needs this account plus a credential, either a CLI sign-in or an API key. This guide uses the sign-in.

2. Install the CLI in WSL. The same curl command serves macOS and Linux, and macOS also offers `brew install anthropics/tap/ant`.

   ```bash
   curl -fsSL https://platform.claude.com/install/ant.sh | sh
   ```

3. Sign in. Your browser opens, and the first time through you select an organization if you have more than one, then a workspace.

   ```bash
   ant auth login
   ```

4. Make a project directory, create and activate a virtual environment, and install the SDK, whose package name is `anthropic`.

   ```bash
   mkdir claude-quickstart && cd claude-quickstart
   python3 -m venv .venv && source .venv/bin/activate
   pip install anthropic
   ```

5. Keep the program in WSL. Because the sign-in happened there, the code has to run there too in order to find it.

A short SDK program is one of three ways to send the first request. cURL and the `ant` CLI are the other two.